**Q: On long tasks at xhigh effort, Claude Sonnet 5 returns mostly thinking, and then the actual answer cuts off partway. What's going on?**

Check whether the response has `stop_reason: "max_tokens"`. If so, the output budget ran out. The `max_tokens` value is a hard limit on total output, thinking plus response text, and on long tasks adaptive thinking can use a large share of it. A tight budget can produce a response that is almost entirely thinking, followed by a truncated answer.

Either of two changes resolves this: raise `max_tokens`, or drop the effort parameter, which trades intelligence against token spend, to `medium`. Whenever you run Claude Sonnet 5 at `high`, `xhigh` or `max`, leave headroom in `max_tokens` for both thinking and tool calls.